To connect AI strategy with execution, a retailer relies on people who can spot high-value use cases in their domains, push adoption without letting quality standards slip, measure the impact, and give feedback to improve the AI's accuracy. Anthropic assigns these four tasks to category managers, digital marketing leads, store directors and customer service managers. Its Enterprise AI Transformation Guide for Retail groups them together as middle management, one of four audiences for AI training.